**`src/card.tsx` and `src/brief.ts`**

`src/card.tsx` defines the "brief ready" JSX card and its web fallback in the Chat SDK × Claude Managed Agents quickstart (`managed-agents/chat-sdk` in anthropics/claude-quickstarts), where a research analyst produces a brief on a topic the user asks about. `src/brief.ts` defines the shared card and trace formats, which are what the server writes and the page renders. A trace is the collapsible record of a turn's tool calls that stays in the transcript.